**Q: What ships inside the Xsolla AI Toolkit plugin for Claude? Just skills?**

Skills make up most of it, but there is also a connector. The Xsolla AI Toolkit plugin, listed in the Claude marketplace, includes a connector named Xsolla Docs, which connects to xsolla.mcp.kapa.ai. Alongside it come eight skills:

- catalog-design
- headless-checkout-integration
- login-setup
- login-styling
- merchant-setup
- production
- shop-setup
- webhooks-impl

Together they span the work from opening a merchant account (merchant-setup) to going live with real payments (production), and shop-setup serves as the entry point for building a complete shop.